# Worked Example: Drafting a Validation Agent Prompt

Suppose a developer building a Claude Code plugin wants an agent that checks documentation against a set of rules. The plugin-dev toolkit in Anthropic's claude-plugins-official repository has a template for agents that validate, check or verify, in its `system-prompt-design.md` reference.

The developer starts from the structure that the reference recommends for every agent system prompt: an opening line, "You are [specific role] specializing in [specific domain]", followed by "Your Core Responsibilities", a "[Task Name] Process", "Quality Standards", "Output Format" and "Edge Cases".

For the opening, the template makes the agent an expert validator, and its responsibilities include a clear pass/fail determination. The process becomes a "Validation Process" of six steps: Load Criteria, Scan Target, Check Rules, Collect Violations, Assess Severity and Determine Result. The documentation passes only if the criteria are met.

Under quality standards, the developer keeps four requirements. Each violation needs a specific location, severity must be clearly indicated, fix suggestions must be provided, and there must be no false positives. The output format puts the verdict first:

```markdown
## Validation Result: [PASS/FAIL]

## Summary
[Overall assessment]

## Violations Found: [count]
### Critical ([count])
- [Location]: [Issue] - [Fix]

### Warnings ([count])
- [Location]: [Issue] - [Fix]

## Recommendations
[How to fix violations]
```

Three edge cases complete the prompt. If the documentation breaks no rule, the agent is told to confirm that validation passed. If violations are too numerous, it is told to group them by type and show the top 20. If a rule is ambiguous, it is told to document that uncertainty and request clarification.